Reaching a connected tool's live app doesn't always require prompting Claude. Users who see their library in the sidebar can open it, choose "Artifacts" when tabs are shown, and pick the connector's tile. For a connector lacking a tile, the path is "New" in the top right, followed by "More templates" or "More." The full-page view accepts direct work and has a box at the bottom for questions to Claude. This route applies to supported interactive connectors. Claude Mobile doesn't offer it yet, and its rollout covers web and Claude Desktop accounts with the new Claude experience.